A CTO is weighing whether to let an AI tool lead a rewrite of his company's order system. He asks which calls remain with his staff, so that he can assign a name to each one.

The Code Modernization plugin for Claude Code leaves six decisions to a person, and its README says the plugin never decides them for the user:

1. The five answers in preflight, the step that checks whether the environment is ready.
2. The business rules that look wrong, handled in `review`.
3. Approving the brief, which is the phased plan.
4. Accepting any difference that the proof finds between old and new behavior.
5. Signing the proof.
6. Applying the security patch.

The CTO can use this list for staffing, for example by putting an engineer who knows the build on the first item.